An engineer on a travel-booking agent wants to know how much quality the product loses when Claude's earlier reasoning is discarded after history edits. He adds the `thinking-binding-controls-2026-08-01` beta header to Claude API requests, changes nothing else, and sees identical results.

His run did not test enforcement. Preserved thinking applies a prefix check to replayed `thinking` blocks, verifying that the conversation before each one is unchanged. When only the beta header is sent and the request gets no error, failures of that check are recorded as `thinking_mismatch_allowed`, and no block is dropped. That makes a header-only run a good way to locate edits in production traffic, but it says nothing about cost.

To measure the cost, he also has to set `prefix_mismatch_behavior` under `thinking.block_binding`. The value `"drop_block"` is the one to use for measuring, since it removes the failing blocks while requests keep succeeding.